Priya runs support tooling for a software company and has been reading her chatbot's answers one by one, ticking them right or wrong in a spreadsheet. A model acting as judge can do that grading. The Claude Cookbook guide "Retrieval augmented generation" (published July 2, 2024) shows the pattern in its end-to-end evaluation. Retrieval augmented generation (RAG) lets Claude answer from a knowledge base. In the recorded run, Claude 3 Haiku generated the answers and Claude 3.5 Sonnet judged them, comparing each Generated Answer with a reference Correct Answer. The verdict came back as XML:

```xml
<content>
<explanation>...</explanation>
<is_correct>true</is_correct>
</content>
```

A wrong answer carries `false` inside `is_correct`. Priya can count the `true` values to get end-to-end accuracy and read the `explanation` text to learn why an answer failed. Current models will produce different absolute scores than that run.